Two teams at a fintech startup pin different Opus versions through environment variables, and Sofia, who runs the Claude apps gateway, needs to know what an engineer on both teams ends up with.

Under `policy_mode: layered` (Claude Code v2.1.316 or later on every gateway replica), entries in `env`, `modelOverrides` and `skillOverrides` merge by name. The first-listed matching policy that sets a name supplies its value.

```yaml
managed:
  policy_mode: layered
  policies:
    - match: { groups: [payments] }
      cli:
        env:
          ANTHROPIC_DEFAULT_OPUS_MODEL: claude-opus-4-7
    - match: { groups: [mobile] }
      cli:
        env:
          ANTHROPIC_DEFAULT_OPUS_MODEL: claude-opus-4-8
          ANTHROPIC_DEFAULT_SONNET_MODEL: claude-sonnet-4-6
```

The engineer gets `claude-opus-4-7`, because `payments` comes first, and also `claude-sonnet-4-6`, because only `mobile` sets that name. A policy's `desktop` keys are handled separately: apart from `managedMcpServers`, they merge by the rules for the base `desktop` block.